Two colleagues at a small publisher are each testing a skill. One skill exports a catalogue to a CSV file, and the other rewrites blurbs in a warmer voice. They want to know whether both can be scored with pass/fail checks.

Anthropic's skill-creator skill, from the claude-plugins-official repository, draws a line between the two. It says good assertions, the checks applied to a test run's output, are objectively verifiable and have descriptive names. The names matter because they appear in the benchmark viewer, where someone glancing at the results should immediately understand what each one checks. The CSV export suits that approach.

The blurb rewriter is a different case. Subjective skills, such as those for writing style or design quality, are better evaluated qualitatively, and skill-creator says: "don't force assertions onto things that need human judgment."